`POST /v1/organizations/users/{user_id}/sign_out`, in beta on the Admin API for Claude Enterprise organizations, is safe to retry. It returns 200 even if it finds nothing left to end. A second request ends any session, trusted device, or OAuth token that the person has gained since the first. A 503 means that a service the request needs is temporarily unavailable: what the request already ended stays ended, and sending it again ends the rest.